**Our job queue sometimes delivers a message twice. What should an unlink job carry so that duplicates do no harm?**

Put the `connection_id` in the job. For Linked billing (Claude Platform OAuth, beta), a revocation request to `https://auth.claude.com/v1/oauth/revoke` that names a `connection_id` ends that single connection and no other, and it's the identifier to use whenever you have it.

Duplicates are safe because of how the response works. Its `revoked_connection_ids` field lists the connections that the request ended. The first delivery ends the connection, and a second finds nothing left to end and returns an empty list.

The alternative, `user_profile_id`, reaches further: it ends every connection of your app on the profile, including one that the customer made later.